The configured URL in Inference hooks is called exactly as written. Anthropic adds no path suffix to it, which leaves the choice of path to whoever builds the AI security server (the HTTPS service that returns allow or deny verdicts). An administrator of the Claude Enterprise organization, the only kind with this feature, enters the URL. It has to be the final destination, because the server is required to respond without redirects.